**`/telegram:configure` with no arguments**

`/telegram:configure` without arguments is the status view of the Telegram plugin in Anthropic's claude-plugins-official repository. The skill tells Claude to read both state files and report whether the bot token is set, showing only its first 10 characters in masked form (`123456789:...`). Claude is also to give the DM policy with a one-line meaning, the count and display names or IDs of allowed senders, and the count of pending pairings with their codes and display names. The report ends with a concrete next step based on that state.